**RBAC in a Claude organization**

Role-based access control (RBAC) governs capability access in a Claude organization, covering capabilities such as Cowork and Code. It also determines who can create and share skills. RBAC works within the org-level skill and plugin policy settings, namely User-created skills, Skill sharing and Publishing in Organization settings > Plugins & skills (Policy tab). Those settings set the outer limits, and roles decide access inside them.